**Q: I've created the tunnel and tokens in claude.ai. Okay to paste it all into a chat message to our engineer?**

Keep the tokens out of chat. For a Claude Enterprise MCP tunnel, the Owner hands over two kinds of values. The tunnel ID (starting with `tnl_`) and the domain (such as `abc123.tunnel.anthropic.com`) are simply given to the engineer. The connect token and, if one was created, the setup token travel through your organization's secrets manager.

Both tokens carry real authority. A tunnel client using the connect token can receive any request for the tunnel, and a setup token lets its holder add or revoke a certificate authority (CA) on it.